**Which credential should code you only partly control use?**

Your product hands work to an agent in a sandbox, and the agent calls Claude for one of your linked customers. You don't fully control that code. Under Linked billing, the beta Claude Platform feature that lets customers pay for Claude usage through their own Claude organization, such calls are billed with a token limited to that single customer, namely the customer's own OAuth access token. Billing this way requires switching on **Offline access** for the app.